**Sending Claude an image without encoding it**

When a picture already has a web address, a Python program can show it to Claude with no file reading and no base64 step. The address goes straight into the Messages API request, inside an image block whose `source` is marked `"type": "url"`. This form is the URL image block, used below alongside a text prompt:

```python
response = client.messages.create(
    model="claude-opus-5-6",
    max_tokens=16000,
    messages=[{
        "role": "user",
        "content": [
            {"type": "image", "source": {"type": "url", "url": "https://example.com/image.png"}},
            {"type": "text", "text": "Describe this image"}
        ]
    }]
)
```